`anthropic-ai/sdk` on Packagist is the Anthropic PHP SDK for the Claude API. It uses value objects and the builder pattern, and its latest version is `1.25.0`. The `anthropic` gem on RubyGems is the Anthropic Ruby SDK, which offers Sorbet types and streaming helpers. The latest Ruby SDK version is `2.25.0`. Each is a general-purpose Messages API client.